Rosa opened a small pull request, got a security review with a finding, and sees no proposed fix beside it. She asks a teammate whether one is coming.

It comes in a second review. The sample workflow of the Claude Security plugin for Claude Code sets:

```yaml
suggest_patches: later
report: ${{ needs.claude-security.outputs.report }}
```

With `later`, fixes are drafted in a second job, `claude-security-fixes`, which starts after the first job has ended. It reruns the same steps and receives the first job's `report` output. On a small pull request, its review arrives about 9 to 13 minutes after the first one, with a receipt of its own. Setting `suggest_patches` to `"false"` leaves fixes out.

AI agents write each suggested fix, so Rosa should review the fix before she commits it.